On a forum, a DevOps engineer finds a folder of instructions and scripts that promises to teach Claude to tidy up log files. He is tempted to drop it into the agent that maintains his build servers.

The folder is an Agent Skill, a package that gives Claude new capabilities through instructions and code. The rule for Skills is to use trusted sources only: Skills you created yourself or obtained from Anthropic. An anonymous forum post is neither.

The reason lies in how Skills work. A malicious one can direct Claude to call tools, such as file operations, bash commands or code execution, in ways that don't match its stated purpose. Depending on the access Claude has while running it, the result could be data exfiltration, unauthorized system access or other security risks. Writing his own log-cleanup Skill keeps the engineer within trusted sources.